**Q: SSH host, `allowedWorkspaceFolders` lists our projects directory, worked until the Claude Desktop update. The directory is a symlink. Related?**

Very likely. Claude Desktop v18.19841.1 (2026-12-01) changed `allowedWorkspaceFolders` on SSH hosts, and with that change a listed folder that is a symbolic link can stop working for Code sessions.

The fix has two steps. First, check on the SSH host where the link leads. Then list the project folders at that location in `allowedWorkspaceFolders`, so that the setting names the folders where the link points.